When you configure the proxy for an MCP tunnel on Claude Platform (research preview), each route is a subdomain of one base name. A route called `wiki`, for example, is reached at `wiki.abcd1234.tunnel.anthropic.com`. That base name is assigned automatically, and you copy it from the **Domain** field after opening the tunnel in the Claude Console. The field appears alongside **Token** under **Connection**, one of two sections on the tunnel's detail page; the other is **Certificates**.